**We route traffic across several Claude models, and some reject forced tool calls. Is there one approach that runs everywhere?**

Yes: leave `tool_choice` at `auto` in your Messages API requests. It works on every model, including those that return a 400 error for the forced types `any` and `tool` (Claude Fable 5.2 and 5.1, Mythos 5.2 and 5.1, Opus 5.6 and 5.5, Sonnet 5.6 and 5.5). It also lets Claude think or explain before calling a tool.

Then choose by what forcing was doing for you:

1. For a call to a particular tool, ask for it in a `user` message. Claude might still skip it, so check for a `tool_use` block.
2. For tool inputs that match your schema, use strict tool use.
3. For a response in a fixed JSON shape, use structured outputs.